With `auto` tool permissions in a Claude Managed Agents multiagent session (beta), the client's intent is limited to its `user.message` text and its `user.define_outcome` description on the primary thread. That limit does not hide everything else from the server. Other text in the session remains readable to it and can influence a permission decision, including in the direction of allowing a tool call.